A guitar teacher posts short clips on Instagram and full lessons on YouTube. He wants to know whether people skip his clips, how long they stay with the lessons, and how they found them.

Windsor.ai for Social Media, a connector he can add to Claude from the Claude marketplace, reports on both accounts. For Instagram, he can ask for followers, reach, views, interactions, Reels average watch time and skip rate. For YouTube, the available reports are views, watch time, subscribers, traffic sources, search terms, retention and comments. His question about skipped clips maps to Reels average watch time and skip rate. YouTube watch time and retention address how long students keep watching, while traffic sources and search terms address how they arrived. After connecting the two accounts, he asks Claude for these reports.